**Putting a check in the prompt (Claude Code)**

A check in the prompt is the least strict of the ways to have Claude Code verify its work. You simply add the instruction to your message:

```text
run the auth tests after, and keep going until they pass
```

This approach works for any task and requires no setup. Its limit is that nothing enforces it: Claude decides for itself when it is satisfied. Stricter options in Claude Code include `/goal` and a `Stop` hook.